**Only the final screenshot seems to matter to me. Can I reply to that call and drop the results for the click and the typing to keep the conversation small?**

Dropping them gets the request rejected. With Claude's `computer_toolset_20260801` toolset, every `tool_use` block in a response needs a `tool_result` of its own, whose `tool_use_id` equals that block's `id`. All of those results go together in the next `user` message. If any block goes unanswered, the Messages API returns an `invalid_request_error`. The same rule breaks loops that read only the first block: they fail on their next call. The extra results are small, because a click or a `type` needs only a short acknowledgment:

```json
{"type": "tool_result", "tool_use_id": "toolu_01HqCF3nJ4Vzr8sTkPZ2wxYA", "toolset_name": "computer", "content": [{"type": "text", "text": "OK"}]}
```